The `slint` component of Slint AI Plugins, a plugin in the Claude marketplace, covers five topics according to its description. They are the Slint language, layout, compile-time gotchas, interop and an MCP server. The same description says the component is for work on `.slint` UI code and for wiring that code to Rust, C++, JS or Python.